`execute_action` is the MCP tool that runs a catalog action in the `build-mcp-server` skill's search + execute pattern. Given an `action_id` and a `params` record, it finds the action, throws an "Unknown action" error if there is no match, validates the parameters against the action's `paramSchema`, dispatches the action and returns the result.

```typescript
server.registerTool(
  "execute_action",
  {
    description: "Execute an action by ID. Get the ID and params schema from search_actions first.",
    inputSchema: {
      action_id: z.string(),
      params: z.record(z.unknown()),
    },
  },
  async ({ action_id, params }) => {
    const action = CATALOG.find(a => a.id === action_id);
    if (!action) throw new Error(`Unknown action: ${action_id}`);
    validate(params, action.paramSchema);
    const result = await dispatch(action, params);
    return { content: [{ type: "text", text: JSON.stringify(result) }] };
  },
);
```